**Q: A review case from the Claude API lists `organization_banned`. Does that prove the suspension is still in force, and what else can show up in that list?**

It doesn't prove that. In cases returned by the beta List Review Cases endpoint (`GET /v1/compliance/review/cases`), the `enforcement_actions` array is a record of what Anthropic did, oldest first. An action stays in the array even if Anthropic later lifts it.

Each entry is an object with one of three `type` values:

- `refusal`: at least one listed message ended in a refusal.
- `warning_letter`: Anthropic emailed the organization a warning.
- `organization_banned`: Anthropic suspended the whole organization.

```json
"enforcement_actions": [
  { "type": "refusal" }
]
```

Anthropic can add actions after it has sent the case, so the array you read first may grow later.